**Why an illiquid sleeve's breach produces no trade**

An illiquid sleeve that has drifted outside its band cannot be traded back into line. For that reason a breach in private equity, venture or real assets is presented as context, a signal about commitment pacing, with no change generated against it. Such sleeves also typically have wider bands than liquid ones. For flagging positions in general, the threshold is the firm's stated band or a default of ±5% absolute. Anthropic's Claude for Financial Advisors plugin gives Claude these instructions in the drift analysis of its portfolio-rebalance-review skill.